Adding `cache_control` to a Claude API request does not guarantee that anything gets cached at that spot. When the content leading up to the marker is too short, no cache write happens there, so later requests have nothing to read back from that point. The cause is the minimum length rule of prompt caching, which is measured against the content up to each cache breakpoint.